Before planning speed improvements for a Claude application, a developer should establish which platform it runs on and which settings its own code determines. The platform matters because the set of available latency levers varies from one to another. Code ownership matters because many levers may be set by a framework underneath the application, as is the case with the Agent SDK and Managed Agents.